**Q: My understanding is that Adspirer Social Ads only handles targeting, and the creative and copy are left entirely to me. Is that so?**

No, it works on all three. According to its Claude marketplace listing, Adspirer Social Ads builds and refines audience targeting using lookalike audiences, custom audiences and retargeting. On the creative side, the listing says it tests ad creative and catches creative fatigue, the point where an ad wears out with its audience, before it costs the advertiser. It also writes and refreshes ad copy and primary text. The agent works on Meta Ads, meaning Facebook and Instagram, and on TikTok Ads.